While tidying settings for a harbor's berth-scheduling agent, a developer reorders a database connection string so that the user comes after the password, which happens to contain a backslash. The string is written as space-separated pairs instead of a URL.

The order matters when upgrading self-hosted Claude Managed Agents from any release. In a `key=value` string, if another key follows `password` or `sslpassword`, the password must be in single quotes. Any quote or backslash inside it must be escaped with a backslash. Otherwise, the server doesn't start.

For the password `pier\nine`, the correct form is:

```text
host=db.example.com password='pier\\nine' user=agents
```

The quotes are required because `user` follows, and the doubled backslash stands for the single one. A quote in the password would be written as `\'`.